**Q: I administer our Pliant account and want to know what Claude could touch in our team structure. It looks like the connector has tools for removing and deactivating things as well as creating them. Is that so?**

That's right. The Claude connector for Pliant, the corporate card and spend management platform, lists team and member tools of both kinds. For building and assigning, it includes `create_team`, `add_team_members` and `assign_project_team`. For scaling back, it includes `demote_team_managers`, `deactivate_member`, `deactivate_team` and `delete_teams`. Deactivating a team and deleting teams are separate tools. Pliant's listing in the Claude marketplace says that changes require your approval and that Claude only accesses data permitted by your Pliant role.